During day-long sessions on her simulation code, Lucia, a graduate researcher, notices that Claude Code loses details from the morning. She wants to know when that happens.

The likely cause is compaction: when the context window fills up, Claude Code summarizes the conversation to free space, which can lose details. Hooks are commands that run at lifecycle events, and two events bracket this one. `PreCompact` fires before context compaction, and `PostCompact` fires after it completes.

```json
{
  "hooks": {
    "PreCompact": [
      { "hooks": [{ "type": "command", "command": "echo \"before $(date)\" >> ~/compact.log" }] }
    ],
    "PostCompact": [
      { "hooks": [{ "type": "command", "command": "echo \"after $(date)\" >> ~/compact.log" }] }
    ]
  }
}
```

To re-inject critical context after every compaction, Lucia adds a `SessionStart` hook with `"matcher": "compact"`, whose plain stdout text joins Claude's context.